**Can I promise my manager that a task budget guarantees Claude never spends more than that many tokens?**

That promise would be wrong. A task budget (beta on the Messages API, header `task-budgets-2026-03-13`) is a soft hint, and the API doesn't enforce it. A supported model such as Claude Opus 5.6 might occasionally go past the budget when it is mid-action and interrupting would be more disruptive than finishing.

For a hard cap on cost or latency, combine two settings. Use `task_budget` as the target Claude paces against across the agentic loop, and set a reasonable `max_tokens` as the absolute ceiling that prevents runaway generation. Keep in mind that `max_tokens` caps each individual request, while the budget spans the loop.